**Qualities behind one frontline hiring platform's model choice**

High context capacity for long hiring histories, a naturally helpful tone, and reliable reasoning with low hallucination rates were the qualities of Claude models that particularly impressed one team after it compared several AI models, according to an Anthropic case study. Senior Director of Strategic Projects Will Jensen added that Claude models fit his company's view of trustworthy AI in frontline work. His company, the frontline workforce management platform Fountain, made Claude the base of its AI-native strategy.